Early in the afternoon, a game developer's coding agent answers quickly. By evening, after hours of reading files and running tools, there is a noticeable pause before each reply begins. She asks a colleague why the wait keeps growing.

Anthropic describes one cause in its November 2, 2026 announcement of message threads. A coding agent might make hundreds of requests in a single session, and without message threads each request resends every earlier message and tool result. Once the conversation grows to hundreds of thousands of tokens, sending all of it again adds time before Claude starts responding. That wait is measured as time to first token (TTFT). Message threads, a public beta feature of the Messages API, reduces TTFT by having the agent send only what is new since the last turn. She turns it on by adding the `thread` parameter to her agent's requests.